**Claude Code refused to run a command and said something "gave no verdict (timed out)". Did it decide my command was dangerous?**

That wording doesn't report a finding against your command. Auto mode is the Claude Code permission mode in which a classifier checks actions for you, and a denial containing `gave no verdict` means that server-side classifier review left Claude Code without a usable verdict for the action. A typical message looks like this:

```text
The server-side auto mode classifier gave no verdict (timed out), so auto mode cannot determine the safety of <tool>.
```

The text in parentheses is a category. Claude Code adds one only when it can work out what happened, so `(timed out)` is a single example, and some `gave no verdict` denials carry no category at all.